# A conversation about which switches a label check needs

Two engineers at a Claude Enterprise organization are configuring Inference hooks, the feature that asks their AI security server for allow or deny verdicts. They plan to use file checks (beta) to screen uploads by Microsoft Purview Information Protection (MIP) label.

**Ines:** Our rule only looks at labels. Do we have to turn on **Send file content** to get them?

**Marek:** No. Anthropic pulls the labels from the file's own bytes with that switch in either position. It's off by default, and then a file frame has none of the file's bytes or text.

**Ines:** So the server never sees what a document says.

**Marek:** Not through file frames. Prompt frames still arrive while **Check prompts and tool calls** is on, which is the default, and one may include text extracted from a file we allowed.

**Ines:** And if we turn that switch off?

**Marek:** The extracted text stops coming. So do members' prompts, tool calls, and text that an app puts in a message, and our server can't check what it doesn't receive.

**Ines:** I want to keep tool calls. Will our draft rules interrupt them during the trial?

**Marek:** Not in shadow mode, where a deny blocks nothing. With **Validate tool calls** on, we get the tool call frames and every call still runs.

**Ines:** What about uploads that aren't Office documents?

**Marek:** Labels are read from Word, Excel, PowerPoint and PDF files. Kinds that Anthropic doesn't read, like images or text files, come back `not_applicable`. Someone can also get that answer by zipping a labeled file, so we decide those from the frame's other fields. Content helps only if we send it.